The `submit-solution` skill in anthropics/cwc-workshops has Claude commit a StockPilot workshop solution on a branch named `solution/<their-name-or-handle>`. Claude adds the starter agent file, writes a commit message giving the subagent approach and score, and pushes.

```bash
git checkout -b solution/<their-name-or-handle>
git add agent-decomposition/agents/starter/agent.py
git commit -m "Workshop solution: <subagent approach>, <score>%"
git push -u origin solution/<their-name-or-handle>
```

Claude asks for the name or handle if it does not have one. Attendees who lack push rights to anthropics/cwc-workshops fork first with `gh repo fork --clone=false` and push to their fork.